Firewall or network settings can be configured to allow the connection to the Claude API endpoint, and doing so is one fix to try for a Claude API connection error. This step follows naturally from checking whether existing firewall rules or network restrictions are blocking the request. It is one of three suggested steps, and the remaining one is to make sure no VPN is in use when the request runs.